Work on Loopio projects from Claude is spread across five tools. At the project level there are `list_projects` and `create_project`. At the entry level there are `list_project_entries`, `create_project_entry` and `update_project_entry`. Going by the names, both levels have listing and creating, and entries also have updating. All five belong to the Loopio plugin, which connects Claude to Loopio, the AI-powered RFP (request for proposal) and proposal response platform.